**Support reply: "Our results differ between deployments"**

> We run one Claude agent through several cloud platforms plus the Message Batches API. It trims old tool results between requests. Some routes return 400s and others report nothing. Are the quiet ones exempt from preserved thinking?

They are not exempt. Preserved thinking checks that the conversation before each `thinking` block matches what produced the block, and trimming earlier tool results breaks that match. Amazon Bedrock, Claude Platform on AWS, Google Cloud and Microsoft Foundry all run the check. Three things explain the uneven picture.

**Model and platform defaults.** When the enforcement field (`drop_block` to discard invalid blocks, `error` to fail) is unset, a request can return with no drops and no 400, which proves nothing about validity. Enforcement is on by default for the 5.6 models, Claude Fable 5.2 and Claude Mythos 5.2, and for Claude Mythos 5.1 on the Claude API, Vertex and Foundry. On those, even a request with the preserved-thinking header alone gets the 400.

**Visibility.** The response is the only place any platform exposes the outcome. Whether the diagnosis header reaches you on a 200 is each platform's choice.

**Batches.** With the field unset, the Message Batches API never fails an item on this check. It drops the failing blocks or, on some models, can let them through, and it sends no diagnosis header. Set `"error"` explicitly if you want those items to fail.

Before testing on a given cloud, confirm the controls exist there. Beta names are the same wherever a beta is offered, and each beta's page lists its platforms. Where the controls are missing, the opt-in test is unavailable, and a 400 is handled by stripping the thinking, retrying, and recording and persisting that strip.